**I assumed I could ask for page 2 or page 3 when listing Message Batches on the Claude API. What's the page number parameter called?**

List Message Batches (`GET /v1/messages/batches`) paginates with cursors instead of page numbers. A cursor is the ID of an object that marks your position in the list, and two optional string query parameters accept one:

- `after_id` returns the page of results immediately after the object with that ID.
- `before_id` returns the page of results immediately before the object with that ID.

```bash
curl "https://api.anthropic.com/v1/messages/batches?after_id=msgbatch_013Zva2CMHLNnXjNJJKqJ2EF" \
    -H 'anthropic-version: 2026-10-21' \
    -H "Authorization: Bearer $ANTHROPIC_API_KEY"
```

That call returns the batches that directly follow `msgbatch_013Zva2CMHLNnXjNJJKqJ2EF` in the list. The endpoint's other query parameter, `limit`, sets the page size.